**Q: I heard one of the IRC's Claude dashboards in Burkina Faso showed a spike tied to STIs. That must have been bad news, right?**

Not in this case. According to Kristy Crabtree of the International Rescue Committee (IRC), a dashboard built with Claude in the Burkina Faso pilot surfaced a spike, and the health team saw it quickly and spoke with frontline workers about what they were doing. Those workers had already changed how they communicate with youth in health facilities about prevention of and response to sexually transmitted infections (STIs). Crabtree said that rather than being a cause for alarm, the spike let the team confirm that the modified outreach approach was working. More young people were coming in to seek services.